**Briefing: AI Upskilling After a Successful Pilot**

*Based on Step 3, "Scale impact," of Anthropic's Enterprise AI Transformation Guide for Life Sciences.*

**The recommendation.** Anthropic advises life sciences organizations to use their AI pilots as a launchpad for upskilling, that is, for building AI skills among employees.

**Who is covered.** Every role is in scope. The guide states that scaling success requires building deep AI capability "from the C-suite to your bench scientists," which places executives among the learners alongside laboratory staff.

**Learning by doing.** The guide warns against overlooking experiential learning, which means learning through hands-on activity, and it offers hackathons as its example. Anthropic's claim is that hackathons supply energy and experimentation that top-down training never achieves. The mechanism it gives is competition on real problems: when teams compete to solve them with AI, learning happens organically and enthusiasm builds.

**Confirming competency.** Organizations can also create certification programs, according to the guide. The method it suggests for validating competency is real-world assessment rather than multiple-choice tests.

**Questions for leadership.**
- Does the upskilling plan reach the whole range of roles, including both the C-suite and bench scientists?
- Does it include experiential learning such as hackathons, or only top-down training?
- Are hackathon teams competing on real problems?
- If a certification program is planned, does it rely on real-world assessments?